Running Bluesky accounts for three different restaurants, a marketing assistant once wrote a playful post in the bistro's tone that was meant for the formal steakhouse. She now wants to settle which account she is working on, who reads it and how it sounds before she writes a word.

Automations.app covers this step with `bluesky-account-identity-brief`, one of the skills in its Bluesky Posts Skills plugin for Claude. The skill pins five things: the correct Bluesky handle, the DID (an identifier for the account), the account identity, the audience and the brand voice. Its place in the process is at the start, before drafting or reporting. The assistant would therefore use it ahead of writing the steakhouse's posts, and also ahead of preparing a report on that account, so that both tasks refer to the right restaurant.